"Can cost per task go up?" is the cost question in `/claude-api latency-optimize`, the workflow for cutting latency in a Claude application, and it has three standard answers. "No extra cost", the default, keeps total cost per task at or below today's, and paid options count only if savings elsewhere cover them. "Up to double today's cost" keeps total cost per task within twice today's. "No cost limit" makes latency the priority, whatever it costs per task.